Two colleagues building a travel-itinerary planner work through Anthropic's hosted Managed Agents guides against their company's self-hosted Claude Managed Agents server. One runs the SDK and `ant` CLI samples and sees sessions appear on the server. The other runs the cURL samples, and nothing shows up there.

The difference lies in where the address comes from. SDK and CLI examples call the self-hosted server when they run in a terminal where `ANTHROPIC_BASE_URL` holds the server's address and `ANTHROPIC_API_KEY` holds the server API key. The cURL examples spell out `https://api.anthropic.com`, so that address has to be swapped for `$ANTHROPIC_BASE_URL` before running one. For the quickstart stack, set the variables from the directory holding `.env`:

```bash
export ANTHROPIC_BASE_URL=http://127.0.0.1:8400
export ANTHROPIC_API_KEY=$(grep '^CMA_SERVER__API_KEY=' .env | cut -d= -f2)
```

Claude Code and `docker compose` read the same variables, so don't run them in that terminal.